# Design note: where Claude Desktop applies the egress allowlist directly

In Claude Desktop on third-party (3P), the egress allowlist `allowedEgressHosts` isn't enforced only by Claude Code. For three features of Code sessions, the list governs what the desktop app loads or reads.

**Preview pane.** For sessions that run on the device, the app filters what a previewed page, such as a local development server's page, requests. Scripts, fonts, images, frames, and data load from `localhost` and the listed hosts, and requests to other hosts are blocked. The filter is active with the built-in browser on or off, although before Claude Desktop 6.6395.0 it required the browser to be on. From Claude Desktop 20.12914.0, a built-in browser that is on with the `block` policy adds the sites in `builtinBrowserAllowedDomains` to what these pages can load. The filter has two gaps. An unset list, or a list containing `*`, imposes no limit, and some connections that the page's scripts open escape the check, so the limit needs enforcement at a firewall or proxy.

**MCP Apps.** One of the session's own MCP servers can return a widget. The widget loads only from a public website that meets two conditions: the widget names it, and the allowlist contains it.

**Gerrit status.** The app reads the status of a session's pull requests, GitLab merge requests, and Gerrit changes itself. For a Gerrit change on a `googlesource.com` host, the read needs no sign-in, and it happens only when the list allows the change's review host, `<name>-review.googlesource.com`.